**Decision guide: where to go when working with the Claude Code Base Action**

The Claude Code Base Action is a thin wrapper that installs and runs Claude Code in a GitHub Actions workflow with the inputs you provide. You may meet it in a repository of its own, but according to `base-action/MIRROR_DISCLAIMER.md` that repository is an automated mirror of the `base-action` directory in anthropics/claude-code-action, which the file calls the main repository.

**You found a bug in the Base Action.** Report it at https://github.com/anthropics/claude-code-action/issues. The disclaimer says not to submit issues to the mirror.

**You have a change to propose.** Open the pull request against the main repository at https://github.com/anthropics/claude-code-action/pulls. Pull requests should not be submitted to the mirror either.

**You want documentation.** The disclaimer directs readers to the main repository's README at https://github.com/anthropics/claude-code-action#readme.

**Your workflow processes untrusted input.** If it handles issues, fork pull requests or external comments, the Base Action's README says to use `anthropics/claude-code-action` instead. That action provides actor permission checks, restores project configuration from the base ref in PR contexts, and is the supported path for those scenarios.

**You are building a custom workflow on the Base Action.** The action enforces no trust boundaries on its own, so you as the caller are responsible for ensuring that the working directory and prompt are trusted. Running it in a directory is equivalent to running Claude Code there: Claude reads project-level configuration such as `.claude/`, `CLAUDE.md` and `.mcp.json` from the working directory, and the action's own setup steps run from that directory as well.